**I'm sketching a Mac client for teams that share their screens most of the day. I had the impression that the Zoom plugin's Video SDK notes include a pattern for this, with several participant panes. Did I remember that right?**

You did. The Zoom plugin, a partner-built Claude plugin in Anthropic's knowledge-work-plugins repository on GitHub, opens its macOS Video SDK scenarios with the "Pro desktop collaboration client." That scenario has two traits. The participant layout is multi-pane and comes with advanced controls, and the user experience is desktop-focused, meant for "share-heavy sessions," meaning sessions where a lot of sharing happens. Of the five macOS scenarios the plugin lists, this is the one that addresses heavy sharing by name.